**Questions and answers: whose words appear in the work of the deposition-prep skill?**

The deposition-prep skill in Anthropic's litigation-legal plugin (GitHub repository anthropics/claude-for-legal) returns several times to words attributed to a person who never wrote or said them.

*What does the skill say PD 57AC requires?*
It describes PD 57AC as applying to trial witness statements in England & Wales for the Business & Property Courts or any CPR-governed proceeding. The statement uses the witness's own words and contains no argument. It identifies the documents with which the witness refreshed their memory, and it bears the required confirmation of compliance and the legal representative's certificate.

*How can Claude help with such a statement?*
Its role is to get the witness's evidence into the statement without writing that evidence. The skill lets it prepare prompts that draw out actual recollection, capture and organize the witness's answers in the witness's words, list the documents shown to the witness, check a statement the witness drafted against a PD 57AC compliance checklist, and draft the solicitor's certificate of compliance.

*Does any of this carry over to the United States?*
The rules for US depositions, declarations and affidavits differ, but the skill asks for the same discipline. A declaration written in the declarant's voice by someone else is, in its view, a credibility problem at best.

*When may a deposition outline use quotation marks?*
Only when the exact passage is at hand and can be cited. That holds for words attributed to the witness, another deponent, opposing counsel, the court or any record document. An invented prior statement, the skill explains, destroys the impeachment the moment the witness disavows it and the transcript offers no support.